**I've exported an employee's Claude for M365 data, and the laptop goes to a new hire next week. Where should the copies live, and what do I clean up?**

On both Windows and macOS, keep the copies off the device and outside the user's profile, and treat them as a secret.

Before the handover, confirm that the off-device copy holds every folder you copied. Then delete any folders that undoing a store swap moved out of the Office folder. Delete the output folder too, if it is on the device.

Those deletions don't remove the add-in's own storage, which can hold credentials. It stays until you remove the user's operating system profile or wipe the device.